**`permission_error` (403) in the Claude API**

`permission_error`, sent with HTTP 403, says that your API key doesn't have permission to use the specified resource. To investigate, review your organization's access and workspace settings in the Claude Console. Claude Code and the Claude Agent SDK have a further possible cause: continuing a conversation from another organization can result in a 403.